A job that fetches a Claude Enterprise organization's IP allowlist and then replaces it can run with a single scope on its Enterprise Admin API key: `write:ip_allowlist`, which covers both reading and replacing. When the job only needs to view the list, `read:ip_allowlist` is enough. The Admin API endpoints behind these operations are currently in beta.